**Q: I turned on prompt caching for my Claude API agent, so my context window should stay small now, right?**

That's a misunderstanding of what caching does. Prompt caching lets later turns reuse tokens instead of reprocessing them, but those tokens are still in the context window. The unmanaged agent-loop run in the Claude Cookbook's cost optimization notebook (August 9, 2026) showed it: a claims ledger of about 135K tokens was written to cache once, on turn 2, and every turn from 3 to 11 still read between 148,481 and 153,479 tokens from cache. Context never shrank. To actually remove a stale tool result, use context editing's `clear_tool_uses` edit (beta `context-management-2025-06-27`), keeping in mind that each clear invalidates the cache from the edited point forward.